`github.com/anthropics/anthropic-cli/v2/cmd/ant` is the path given to `go install` when installing Anthropic's `ant` CLI for Claude Platform from source. Go 1.26.11 or later is required.

```bash
go install github.com/anthropics/anthropic-cli/v2/cmd/ant@latest
```

The binary lands in `$(go env GOPATH)/bin`. If that directory is missing from your `PATH`, add it:

```bash
export PATH="$PATH:$(go env GOPATH)/bin"
```